A name such as `acme.efs.data` is rejected for an Enterprise Frontier Safeguards (EFS) bucket because it contains dots, while `acme-efs-data` fits the rule of lower-case letters, digits and hyphens only. The name also has to agree with the one already on record, either typed into the Claude Console or passed to the company registering the bucket. It is supplied to the CloudFormation template through the `BucketName` parameter.